# Interview question: scoping IP restrictions for a Claude Managed Agents deployment

**Prompt.** "Your company runs Claude Managed Agents from a Claude Platform organization and also uses Claude in Microsoft Foundry. Leadership turns on IP allowlisting, the beta feature that accepts covered requests only from listed IP ranges. What is now restricted?"

**A weak answer** says that everything is locked to the office network, agents included.

**A strong answer** separates three things.

1. *Requests to manage agents.* The allowlist covers calls to the Agents, Sessions, Environments, Vaults, and Memory stores endpoints. It does not cover the agents themselves, and it doesn't apply to any networking in the Claude Managed Agents runtime.
2. *The rest of the Claude Platform organization.* The Claude Console UI is restricted, along with the Messages, Message Batches, Token counting, Models, Files, and Skills endpoints. The Admin API and the Compliance API are included when the key covers only this organization.
3. *Other platforms.* Claude in Microsoft Foundry is outside the allowlist, as are Claude in Amazon Bedrock, Claude Platform on AWS, and Claude Models on Google Cloud.

**Follow-up.** "Some of our services authenticate through Workload Identity Federation, which issues short-lived tokens rather than keys. Are they exempt?"

The candidate should say no. Both the Claude API endpoints and the Claude Managed Agents endpoints named above are checked whether the caller presents an API key or a Workload Identity Federation token.

**Scoring.** Give full marks when the candidate distinguishes a call to the Sessions endpoint, which is checked against the list, from network traffic inside the agent runtime, which isn't.